**Sorting a storage failure into fix-it or call-them**

Omar is on call for a wedding-planning app built on Claude. Files have stopped landing in the team's Google Cloud bucket, and he traces it to an encryption key version that a colleague disabled and scheduled for destruction.

The Cloud Storage bucket holds Sealed Safety Data as customer-owned storage for Enterprise Frontier Safeguards (EFS, in beta), and Omar can repair this one himself. Because the key version is scheduled for destruction, he runs `restore` first, and then:

```bash
gcloud kms keys versions enable
```

A version that is only disabled needs just the `enable` command. Two other causes have self-service fixes: changed grants or settings (apply again with the same values, checking that the plan destroys nothing) and a deleted custom role (`gcloud iam roles undelete` within 7 days). Anything else goes to your Anthropic account team.